**The role that writes Transcripts to our EFS bucket has `kms:Decrypt`. I assume it can read them back too?**

It can't. With Enterprise Frontier Safeguards (EFS, beta) customer-owned storage on Amazon S3, the IAM role ending in `transcripts` is not able to read a Transcript, even though it does hold both `kms:GenerateDataKey` and `kms:Decrypt` on the bucket's KMS key.

Anthropic uses this role to write Transcripts under the `transcripts/` prefix. The role can also list the versions of those Transcripts and delete the versions permanently. Reading one is outside its permissions.